"Why can't my polling loop see which repair sheet this job is for?" asks an engineer at a bike-share operator. He attached an S3 path when he created the session, and his Python code inspects each queued job for it and finds nothing.

His setup is Claude Managed Agents (beta) with self-hosted sandboxes, claiming work through the Python SDK's `client.beta.environments.work.poller()`. What the poller yields is a work item, the record of a session claimed from the environment's queue. A work item carries the session ID, available in Python as `work.data.id`, but not the session's `metadata`. The same holds for the work item that `ant beta:worker poll --on-work` hands to a spawn script.

The path wasn't lost. It lives on the session, so his launcher needs one more request: `GET /v1/sessions/{session_id}` with that ID, then read `metadata` from the response and stage the repair sheet.